**Q: I assumed the DeepEval plugin for Claude was a single skill for running evals. Is that right?**

No, the DeepEval plugin in the Claude marketplace includes three skills, and only one of them is the evaluation workflow:

- `deepeval` provides the DeepEval evaluation workflow for AI agents and LLM applications.
- `deepeval-otel` exports raw OpenTelemetry traces from an AI application to Confident AI's Observatory.
- `deepeval-tracing` instruments an AI application with DeepEval's native tracing so that its behavior is visible in Confident AI.

Two of the three skills therefore deal with tracing. They differ in the kind of tracing involved: `deepeval-otel` works with raw OpenTelemetry traces, while `deepeval-tracing` uses the tracing that is native to DeepEval.